Token counting gives figures that belong to the model named in the request. During a migration from Claude Haiku 4.5 to Claude Haiku 5.5, count each prompt again with the new model ID and discard the old measurements:

```json
"model": "claude-haiku-5-5"
```

Cost estimates then need recomputing from two new inputs, the Claude Haiku 5.5 token counts and the Claude Haiku 5.5 prices. Those prices include higher rates for long prompts, which the estimate should take into account.